Should a chat window overwrite its text or append to it as a Claude API stream arrives? Overwriting suited the original format, in which `" Hello"` was followed by `" Hello my"` and then `" Hello my name"`. Appending suits the later one, where the pieces are `" Hello"`, `" my"`, `" name"`, `" is"`, and `" Claude."`. These incremental completions arrived with Claude API version `2023-06-01`.